`->pagingEachItem()` auto-pages a Claude Admin API list in the PHP SDK, and it requires version 0.55.0 or later. Applied to the member list of an Anthropic organization, it continues onto later pages.

```php
foreach ($client->beta->organization->users->list(limit: 10)->pagingEachItem() as $user) {
    // ...
}
```

The method `->getItems()` is narrower, returning the items of one page only.